# Decision guide: choosing a platform for mid-conversation system messages

Mid-conversation system messages let you add a system instruction at a later point in a Claude conversation while keeping the cached prefix intact. In the Messages API you append a `role: "system"` message to `messages`; in Managed Agents you send a `system.message` event. This guide compares Claude Platform on AWS, Claude Models on Google Cloud (Google managed) and Microsoft Foundry (hosted on Anthropic).

**If you are building on Managed Agents,** Claude Platform on AWS is the one of these three with listed support. It offers the feature in Managed Agents as well as the Messages API, and a model supported in one is supported in the other. For the other two platforms, the listing covers the Messages API.

**If you want a Claude Mythos model,** look past Claude Platform on AWS, whose list has none. Google Cloud (Google managed) and Microsoft Foundry (hosted on Anthropic) each support Claude Mythos 5.2, Claude Mythos 5.1 and Claude Mythos 5 in the Messages API.

**If you use any other supported family,** the three platforms agree. Each supports these ten models:

- Claude Fable 5.2, Claude Fable 5.1 and Claude Fable 5
- Claude Opus 5.6, Claude Opus 5.5, Claude Opus 5 and Claude Opus 4.8
- Claude Sonnet 5.6 and Claude Sonnet 5.5
- Claude Haiku 5.5

Those ten are the complete list for Claude Platform on AWS. Adding the three Mythos versions gives the thirteen-model list that Google Cloud (Google managed) and Anthropic-hosted Microsoft Foundry have in common.